**Questions about Claude Fable, Claude Mythos and on-demand compaction on partner clouds**

*What does the feature do?*
On-demand compaction lets your application pick the moment when a conversation is summarized. You send the history to the Messages API with this parameter, and the response is one signed `compaction` block that replaces the summarized messages in later requests:

```json
{"compaction": {"type": "summarize"}}
```

*Does it matter whether my Google Cloud models are Anthropic managed or Google managed?*
For model support it does not. Both variants of Claude Models on Google Cloud offer the feature in beta through the Messages API with identical model lists, and Microsoft Foundry (hosted on Anthropic) shares that same list. Foundry hosted on Azure is a separate case with its own list, which includes no Fable or Mythos model.

*Which Fable and Mythos versions work on those three platforms?*
Six do: Claude Fable 5, Fable 5.1 and Fable 5.2, along with Claude Mythos 5, Mythos 5.1 and Mythos 5.2.

*I use Claude Mythos Preview. Is it covered?*
It is not on the supported list for either Google Cloud variant or for Anthropic-hosted Foundry. The Claude API does list Claude Mythos Preview for on-demand compaction, so support there should not be assumed to carry over.

*What has to accompany the request?*
The beta header `compact-2026-09-04` is required. Send it on the summarization request and on every subsequent request that includes the signed block.

*Why is a header involved at all?*
Claude Platform uses beta headers to open up experimental features and new model capabilities that have not yet joined the standard API. On-demand compaction is in that stage, and `compact-2026-09-04` is the header that gives you access to it.